**I'm adding my own route to the Zoom plugin's S2S OAuth with Redis example. How does my handler get hold of the access token?**

Through `req.headerConfig`. In this Server-to-Server OAuth example from the partner-built Zoom plugin for Claude, in Anthropic's knowledge-work-plugins repository, the `tokenCheck` middleware builds a config object holding the bearer header and then hands control onward:

```javascript
req.headerConfig = {
  headers: {
    Authorization: `Bearer ${token}`
  }
};

next();
```

Handlers pass that object directly to axios as the request config, so they never build the header themselves. The users route does it like this, where `ZOOM_API_BASE` is `https://api.zoom.us/v2`:

```javascript
const response = await axios.get(
  `${ZOOM_API_BASE}/users`,
  req.headerConfig // Token from middleware
);
```